**Spend levers for an eval hill-climb**

The spend levers are the options to offer when a user hesitates at the cost of hill-climbing a Claude-powered app, that is, rerunning a fixed eval after each change. There are four: fewer rounds, fewer reps (repetitions), a cheaper judge model, or trimming to the discriminating cases. Trimming means ranking cases by cross-rep variance from the baseline run, keeping the top K, and then running the full set on the baseline and the winner at the end to confirm.